# The two processes of a Claude Code self-hosted environment

A self-hosted environment lets Claude Code cloud sessions execute on machines that you operate. The feature is in public beta on Team and Enterprise plans. An Owner enables it by turning on **Allow self-hosted environments** on the **Cloud environments** admin page at claude.ai/admin-settings/cloud-environments.

## Runner and orchestrator

You run up to two processes. The runner executes cloud sessions on your hosts. The autoscaling orchestrator is optional and starts runners as sessions queue. Each process has its own set of flags. Both run on Linux or macOS, which defaults such as `/workspace` and `~/.claude` assume, and Windows isn't a supported runner host. The authoritative flag list for your installed version comes from the CLI:

```bash
claude self-hosted-runner --help
```

## Two words for one thing

An environment appears under two names. CLI flags and environment variables say `environment`, as in `--environment-secret-file`. Metric series and a few API fields still say `pool`: the environment ID is the `pool_id` field, whose value has the form `ccpool_...`. The deprecated `pool` spellings of flags and variables continue to work.

## Flags, variables and units

Most runner flags have a corresponding environment variable, and the flag wins when both are set. Durations need care because the two forms use different units. A duration flag takes minutes or seconds, while its paired variable ends in `_MS` and is always in milliseconds. These two settings are equivalent:

```text
--exit-if-unused-min 10
SELF_HOSTED_RUNNER_IDLE_SHUTDOWN_MS=600000
```

A Helm value of `SELF_HOSTED_RUNNER_STARTUP_TIMEOUT_MS: "15"` therefore sets a 15-millisecond timeout, not the 15-minute default.